After finishing the lesson on log and progress notifications in Claude Academy's advanced course on the Model Context Protocol (MCP), a learner moves on to a walkthrough of that topic. It is listed at 15 minutes and holds the fourth position among the 11 lessons of "Model Context Protocol: Advanced Topics". The title to look for is "Notifications walkthrough".